**Claude sees the original output after a hook blocks**

If Claude can quote a value from its JavaScript's output even though your hook blocked, the hook may have printed no replacement. In Claude Code's experimental Code Mode, blocking from a `PostToolUse` hook that matches the `REPL` tool leaves the original text readable unless an edited copy of `tool_response` comes with it. One JSON document needs to hold both parts: the redacted `updatedToolOutput` and `"decision": "block"`.